A landscaping firm's progress screen shows one row per garden-design job and turns a row green when the job restarts. After a spending increase, three rows turn green and one stays gray. A site manager had pressed stop on that job earlier.

The screen reflects how Claude Managed Agents (beta) treats workflow runs. When a session update that changes or removes the session budget is accepted, each run that the budget paused gets a `workflow_run.status_running` event. A run paused by a `user.interrupt` stays paused and gets no such event, even if the interrupt arrived while the session was at its cap. Continuing it takes two steps in order. First, change the budget or remove it, bearing in mind that removal is permanent for the session. Second, send a `user.message` asking the agent to continue its runs. A message sent before the update is rejected with a 400 error.